To cope with refusals, the author of a tabletop horror-campaign helper wrote a retry loop by hand, then replaced it with the `fallbacks` request field. The app uses Claude Sonnet 5.5 on Claude Models on Google Cloud (Anthropic managed), and the author wonders what to do should the API turn the field away.

Server-side `fallbacks` is in beta on this platform, and that includes the `"default"` form on Claude Sonnet 5.5:

```json
{
  "fallbacks": "default"
}
```

The beta name for the `"default"` form is `server-side-fallback-2026-07-01`. If the API rejects the field, the hand-written loop need not come back. The author removes `fallbacks` from the request and uses the SDK's `BetaRefusalFallbackMiddleware`, which handles the fallback in the SDK instead of on the server.